`output_config.effort` sets the effort level of a Messages API request to Claude Opus 5.6, and that level controls how much the model thinks. It takes five values: `low`, `medium`, `high`, `xhigh`, and `max`. The default is `medium`. This Python request selects `high`:

```python
client.messages.create(
    model="claude-opus-5-6",
    max_tokens=16000,
    output_config={"effort": "high"},
    messages=[{"role": "user", "content": "..."}],
)
```